**What does "AI Fluency for nonprofits" actually cover? I don't want generic prompt tips that ignore our mission.**

"AI Fluency for nonprofits" on Claude Academy covers four areas: research, writing, data analysis and organization-wide AI adoption. It addresses them with the goal of staying true to your organization's mission and values, which speaks directly to your concern. The first three areas are hands-on kinds of nonprofit work, while the fourth concerns bringing AI to the whole organization. Throughout, it builds AI collaboration skills with the 4D Framework, which stands for Delegation, Description, Discernment and Diligence.